Raising the effort level to `xhigh` or `max` changes how much room an automatic conversation summary needs on one Claude model. Requests at those levels should set `max_tokens` to 64,000 or more and stream the response, while at other levels 16,000 is the floor. The reason is that `max_tokens` also bounds the summary written by threshold compaction, a Messages API beta, and an insufficient value can silently leave it cut off or absent. These figures apply to a model whose summaries run long: Claude Opus 5.6 (`claude-opus-5-6`).